Priyanka maintains the backend for a small logistics company, and she wants her AI coding assistant to help her build a Model Context Protocol (MCP) server for the shipment-tracking system. Each time she starts a session, she pastes in the same long note explaining how the server could be hosted, how its tools might be shaped and how sign-in should work.

Agent skills replace that note. A skill is a portable set of instructions that gives an AI coding assistant domain knowledge for a particular task. Skills written for MCP development carry the design decisions themselves: the deployment model, the tool patterns and the auth approach. With such skills installed, for example the ones in the `mcp-server-dev` plugin, Priyanka's agent can question her about her use case and then scaffold an MCP server suited to her answers.